Going from an ordinary function to one that Claude calls with schema-conforming arguments starts with describing those arguments as a JSON schema and placing it in the tool's `input_schema` (only a subset of JSON Schema is supported). The developer then marks the tool definition with `"strict": true`. What remains is processing the calls: a response with stop reason `tool_use` carries `tool_use` blocks whose `input` matches the schema. This define, flag and handle sequence is how strict tool use works on the Claude API.